`rate_limits` and `workspaces.rate_limits` (Python SDK spelling, under `client.beta.organization`) are the Claude Admin API lists that report rate limits for an organization and for a workspace. Both support pagination. They should be paged like the other Admin API list endpoints, because one response is not guaranteed to hold everything. In Python, iterating over the result fetches more pages:

```python
for item in client.beta.organization.rate_limits.list():
    print(item)
```